To learn what terms cover their use of Claude through a university partnership, a user should ask their Claude for Education administrator. The administrator is the contact for details of the governing document, which for the Claude for Education plan is the agreement that Anthropic and the university have made with each other.